Code of Conduct violations and security issues are the two types marked "Immediate" in the escalation matrix of SEP-2148, the Model Context Protocol (MCP) Contributor Ladder created on 2026-01-15. Their routes differ. A Code of Conduct violation escalates first to a Community Moderator and second to a Core Maintainer. A security issue escalates first to a Core Maintainer and second to a Lead Maintainer. The other issue types in the matrix have timelines of 5, 7 or 10 business days.